What you pass when creating the beta client for Claude Platform on AWS wins over what the environment offers. Using the Python names, the client looks at `api_key`, then at `aws_access_key` with `aws_secret_key`, then at `aws_profile`. If none of them was given, it checks for an API key in `ANTHROPIC_AWS_API_KEY`. A process that passes nothing and leaves that variable unset ends up on the final fallback, the default AWS credential provider chain.